**Background-task model with Claude apps gateway sign-in**

Claude apps gateway sign-in gives Claude Code an ordered choice of model for background tasks, such as session titles, unless `ANTHROPIC_DEFAULT_HAIKU_MODEL` pins one:

1. Haiku 4.5, if the gateway offers it and the `availableModels` and `deniedModels` settings allow it.
2. Otherwise, the newest Haiku that the gateway offers and those settings allow.
3. The main model, when no such Haiku exists.

From v2.1.295 through v2.1.353, Claude Code used Haiku 4.5 or else the main model.